# "Automatically approve" mode in Claude Cowork on Team and Enterprise plans

Claude Cowork gives members a mode selector whose choices include "Manually approve" and "Automatically approve," the latter also called auto mode. On Team and Enterprise plans, a pair of organization settings governs auto mode, and both sit in **Organization settings > Capabilities**.

The first, **Allow "Automatically approve" mode**, decides whether members can use the mode at all. It is on by default, so members have the mode unless the organization turns the setting off. Once it is off, the mode selector no longer lists "Automatically approve."

The second, **Start new tasks in "Automatically approve" mode**, decides whether new chats and tasks can begin in that mode. It depends on the first setting: it is on unless the organization turns it off or **Allow "Automatically approve" mode** is off.

Where the second setting takes effect depends on the plan and the surface:

- On Team plans, it takes effect as "Automatically approve" rolls out as the default.
- On Enterprise plans, a new task opened outside the Cowork side panel in Chrome still begins in "Manually approve."
- In the Cowork side panel in Chrome, new tasks already begin in "Automatically approve," and the setting applies there now.

An organization that wants "Manually approve" to remain the default turns the second setting off. That change has limits. Users who have already picked a mode keep their choice, and scheduled tasks aren't affected. The setting concerns the starting mode, and members can switch modes within any session.